Letting Claude Opus 4.8 judge how much thinking a task needs, while the developer steers it through effort, is what Anthropic calls adaptive thinking. The contrasting approach on earlier models was manual, relied on `budget_tokens`, and is named extended thinking. Adaptive thinking is always on for Claude Fable 5.2, Claude Opus 5.6 and Claude Sonnet 5.6, whereas Claude Opus 4.8 and Claude Haiku 5.5 are listed simply as "Adaptive", without the always-on qualifier.